A match in ethics was crucial when the consulting company Quantium decided on Claude: Anthropic's focus on responsible AI development aligned with the ethical standards Quantium holds for itself. The executive who gave that reason also credited Claude with working through complex information quickly while keeping sensitive data protected. Both statements, quoted in Anthropic's case study on Quantium, belong to its Chief Operating Officer, Ben Chan.